**Q: Platform team here. How do we control which plugins, MCP servers and Claude Code versions engineers run?**

Anthropic's AI-native SDLC playbook uses four managed settings keys for this in its regulated-enterprise example:

```json
{
  "disableSideloadFlags": true,
  "allowManagedMcpServersOnly": true,
  "strictKnownMarketplaces": [
    { "source": "github", "repo": "example-corp/approved-plugins" }
  ],
  "requiredMinimumVersion": "2.1.193"
}
```

According to the playbook, `disableSideloadFlags` and `strictKnownMarketplaces` together mean that every skill, agent, hook and MCP server on an engineer's machine arrived through the organization's approved plugin marketplace, never from a home directory. `allowManagedMcpServersOnly` makes the agent's tool surface an allowlist owned by the platform team. `requiredMinimumVersion` refuses to start on a version below the approved floor, so the controls are enforced by a build the organization has actually assessed.